**Does this value need a leading colon? (Claude Managed Agents beta, Ruby SDK)**

The direction in which a value travels answers the question. When your code inspects an event that the session delivered, write the colon, because the Ruby SDK comparison is with a Symbol. When your code builds a hash to post, write an ordinary quoted string, as in `type: "user.tool_confirmation"` or `result: "deny"` passed to `send_`.

```ruby
event.type == :"agent.message"              # correct
event.type == "agent.message"               # wrong: .type is a Symbol
event.evaluated_permission == :ask          # correct
event.stop_reason.type == :requires_action  # correct
```

The same event-type text can therefore look different on the reading side and the sending side.